**Q: Non-streaming fallback times out, Claude Code sends it again. Can I limit that?**

You can, with the environment variable `CLAUDE_CODE_NONSTREAMING_TIMEOUT_RETRIES`. Claude Code 2.1.285 introduced it on September 29, 2026, to cap how many times a non-streaming fallback request is re-sent after it timed out.

Note the scope of the variable. It concerns one kind of request, the non-streaming fallback, and one kind of failure, a timeout. If repeated re-sends of such a request are what you want to bound, this is the variable to set. Run `claude --version` first to make sure your Claude Code installation is 2.1.285 or later.